When nothing overrides the location, the operating system decides where the Claude SDK looks for profile configuration, such as Workload Identity Federation settings. Windows uses `%APPDATA%\Anthropic`, while macOS and Linux both use `~/.config/anthropic`. A team that mounts its profile files at some other path inside a container can point the SDK there through an environment variable that is consulted ahead of those two defaults. That variable is `ANTHROPIC_CONFIG_DIR`.